**Our reviewer says there are several "kinds" of history trimming that hurt Claude's thinking. What are they, and how do I tell them apart?**

There are three. With preserved thinking on the Claude API, a replayed `thinking` block must pass a prefix check confirming that the conversation before it is unchanged. Shrinking history on the client fails that check, and each shape has its own pattern name:

| Pattern | Kind | What happened | `prefix_diff.py` line |
|---|---|---|---|
| `rolling_truncation` | `blocks_removed` | Oldest turns dropped whole | `messages[0..k] removed` |
| `tail_kept` | `blocks_removed` | Older run removed, first message and newest turns kept | `messages[i..j] removed`, `messages[0]` intact |
| `compaction_summary` | `blocks_replaced` | Older turns replaced in place by a shorter summary, tail intact | `messages[i..j] replaced by 1 message(s)` |

For summary-plus-tail compaction, the pattern word can vary between conversations, so read the kind and the diff line too.